**Q: For the `key` action in the Claude Messages API's computer toolset, shortcuts are joined with a plus sign and capitalization doesn't matter, yes?**

Yes to both. In the `text` field of `ComputerKeyInput`, the action's input type, "+" combines modifiers with a key, as in "ctrl+s", "alt+Tab" and "ctrl+shift+Escape". Key names are case-insensitive, so "Tab" and "tab" name the same key.

```json
{"text": "ctrl+shift+Escape"}
```

The supported common names include "Return", "Tab", "Escape", "Up", "Down", "Left", "Right", "Home", "End", "Page_Up", "Page_Down", "Delete" and "BackSpace". Note the spelling of the two paging keys, which use an underscore, while "BackSpace" is written as one word.